**Briefing: the Timebase Historian plugin**

Timebase Historian is a plugin listed in the Claude marketplace. Its listing describes Timebase Historian as a time series historian "built for easy adoption, fast industrial data ingestion, and millisecond queries." A time series historian keeps values together with the time they belong to, and Timebase Historian organizes them into datasets that contain tags.

*Contents.* The plugin has seven parts. One is a component named Historian, which the listing labels "Sends data to another service." The other six are skills: `analyze-history`, `connect`, `find-tags`, `manage-tags`, `tag-naming` and `write-values`.

*Getting connected.* The `connect` skill handles the link between Claude Code and a Timebase Historian MCP server. It has two jobs: making the connection and repairing a connection that is not working. The skill is intended for moments when a user wants to add the Historian, set it up or sign in to it from Claude Code.

*Industrial naming.* The `tag-naming` skill covers the names that tags carry. It both reads and writes Timebase Historian tag names according to industrial ISA conventions. Two kinds of convention are covered. ISA-5.1 deals with instrument identification, which yields names such as FIC-101, TT-205 and LAH-301. ISA-95 and ISA-88 supply the equipment hierarchy.

The remaining four skills work with the stored data and its structure: two look things up or analyze them (`find-tags`, `analyze-history`) and two make changes (`manage-tags`, `write-values`).